**Q: For keeping a key pressed down for a while in the Claude Messages API browser toolset, I'm guessing the key names are the same ones the normal key press uses. True?**

Yes. The action is `hold_key`, which holds a key or key chord down for a duration and then releases it. It uses the same key names as the `key` action, which supports common names like "Return", "Tab", "Escape" and "BackSpace". It also uses the same "+" chord syntax, where a plus sign joins modifiers to a key, as in "ctrl+a".

The difference lies in timing: `key` presses, while `hold_key` keeps the key down for the duration before letting go. Its block is `BrowserHoldKeyToolUseBlock`, with `name: "hold_key"` and a `BrowserHoldKeyInput` as input.